An accounting-software vendor wants to pilot customer-owned storage on a single invoice-parsing feature. The platform engineer worries that the change will ripple into every other Claude integration the company runs.

It won't. On Claude Platform, Enterprise Frontier Safeguards (EFS) is turned on one workspace at a time. EFS, in beta, is Zero Data Retention (ZDR) for eligible organizations, with Sealed Safety Data written to storage they own. Enabling it for the invoice workspace leaves the other workspaces unchanged, including any on **Legacy ZDR**.

The procedure differs in one case. With Legacy ZDR on Claude Models on Google Cloud (Anthropic managed) or on Claude Platform on AWS, the engineer creates a new workspace and selects **Enterprise Frontier Safeguards** while creating it. The invoice feature's requests are then sent from that new workspace.